Claude is, according to Nayid Orozco of Prosper Global, particularly well suited to helping the humanitarian sector make use of the learning from its own work. Orozco, the organization's AI Solutions and Delivery Manager, gave three strengths as the reason: operational research, learning work, and analyzing qualitative datasets. In the interview with Anthropic, Orozco called this "exactly the kind of data learning our work depends on."